Finding out which workspaces a federation rule is enabled for means reading a list of tagged workspace IDs, but that list does not always give the whole answer. An older rule bound only through the legacy `workspace_id` may show no entries at all, and a rule with `applies_to_all_workspaces` set to true disregards the entries during token exchange. In the Anthropic Terraform provider, this list is the `workspace_ids` attribute of each item in the `anthropic_federation_rules` data source.